**Deferring configurations in the quick first pass**

The quick first pass of a measured latency search screens configurations (combinations of Claude model, effort and thinking) on a subset of an eval's tasks. If it can't hold them all, those with the highest measured cost and seconds per task are put off. List price is never the basis for that choice. Each model is kept at its default settings, so that no model is left out whole.